A backend developer at a furniture retailer has a function that builds his inventory tools, and he wants clients to reach them over the web through the Express framework his team already knows. In v2 of the MCP TypeScript SDK this transport is Streamable HTTP, and it takes two steps. `createMcpHandler(createServer)` turns the server factory into a web-standard handler, and `toNodeHandler` adapts that handler to Express so it can be mounted on a route:

```typescript
import { createMcpExpressApp } from "@modelcontextprotocol/express";
import { toNodeHandler } from "@modelcontextprotocol/node";
import { createMcpHandler } from "@modelcontextprotocol/server";

const handler = createMcpHandler(createServer);
const app = createMcpExpressApp();
const nodeHandler = toNodeHandler(handler);
app.all("/mcp", (req, res) => void nodeHandler(req, res, req.body));
app.listen(3000, "127.0.0.1");
```

`createServer` is his function that returns an `McpServer`. The route passes `req.body` along, and as written the server listens on port 3000 of the local address `127.0.0.1` at the path `/mcp`.